To steer an AI towards truth, it helps to know what researchers call sycophancy and in which conversations it is more likely to appear. Claude Academy covers the meaning of the term, the circumstances that make it likelier, and tactics for steering the AI. That material is in "What is sycophancy in AI models?", an entry in the "How AI works" collection.